# Pre-Migration Checklist: From Claude Sonnet 4.6 to Claude Sonnet 5.6

Use this list when planning a move off Claude Sonnet 4.6, the legacy Sonnet model, onto Claude Sonnet 5.6, the current one. Sonnet 4.6 remains callable, so the work can be scheduled.

- [ ] **Read the migration guide.** The Sonnet 5.6 guide has a section covering what changes when coming from Sonnet 4.6.
- [ ] **Search for `budget_tokens`.** It belongs to extended thinking, the manual mode, which is already deprecated on Sonnet 4.6. The thinking mode for Sonnet 4.6 is adaptive thinking, in which the model decides how much to think and the effort parameter steers it.
- [ ] **Expect thinking to be always on.** Sonnet 5.6 has adaptive thinking always on, like Claude Opus 5.6 and Claude Fable 5.2. Sonnet 4.6 and Claude Haiku 5.5 are adaptive without that label.
- [ ] **Find calls that never set effort.** On the Claude API they get `high` on Sonnet 4.6 and will get `medium` on Sonnet 5.6. If other targets are under discussion, Opus 5.6 and Haiku 5.5 default to `medium` and Fable 5.2 to `high`.
- [ ] **Update base prices.** Input / output per million tokens falls from $3 / $15 to $2 / $10. The alternatives cost $4 / $20 (Opus 5.6), $8 / $40 (Fable 5.2) and from $0.10 / $0.50 (Haiku 5.5).
- [ ] **Update the prompt cache read rate separately.** A read costs 10% of base input on Sonnet 4.6 and 5% on Sonnet 5.6, a rate shared with Sonnet 5.5, Opus 5.6 and Opus 5.5. Fable 5.2, Fable 5.1, Claude Mythos 5.2 and Mythos 5.1 use 2.5%.